**Poll app sample: storing and broadcasting votes**

The sample poll app in the In-Meeting Apps guide (Zoom plugin, Anthropic's `knowledge-work-plugins` repository) keeps a `currentPoll` object with `question`, `options` and `votes`. Each vote is saved in `votes` under the `participantId` read from `zoomSdk.getMeetingContext()`. Both creating a poll and recording a vote end with a call to `broadcastPollState()`. A separate `getResults()` function works out every option's count and its percentage of total votes.

```javascript
async function submitVote(optionIndex) {
  const context = await zoomSdk.getMeetingContext();
  currentPoll.votes[context.participantId] = optionIndex;
  broadcastPollState();
}
```